The `read_only` field on a Claude Tag Bundle credential is a Boolean about the Claude Tag API's own reach. When it is `true`, that API (in beta, for Claude Enterprise organizations only) can read the credential but can't update or delete it. The flag doesn't describe what Claude can do with the credential, so it shouldn't be taken as a statement about Claude's access to the service.